**ToolUniverse in the Claude Marketplace**

ToolUniverse is an ecosystem for creating AI scientist systems from any large language model (LLM). It appears in the Claude marketplace as a plugin, the ToolUniverse connector, where its listing calls it "an ecosystem for democratizing AI scientists" with 600+ scientific tools. The word "any" sets its scope: ToolUniverse is presented as working from LLMs in general, and the marketplace entry is the way it is offered for Claude.

Standardization is the method that the listing describes. ToolUniverse, by that account, standardizes how LLMs interact with tools. The count of more than 600 covers four kinds of resource together: machine learning models, datasets, APIs, and scientific packages. These are integrated for three kinds of work, which are data analysis, knowledge retrieval, and experimental design.

It helps to keep the ecosystem and the marketplace item distinct. ToolUniverse is the ecosystem that integrates the tools. The item in the Claude marketplace is a bundle, and its role is to expose ToolUniverse capability via the Model Context Protocol, abbreviated MCP. According to the listing, making ToolUniverse available through MCP enables AI assistants to perform complex scientific tasks. That statement, like the tool count and the description of standardization, is the listing's own claim about the product.